Planning a multi-cloud rollout of end-customer user profiles includes counting the links to set up beforehand. Expect zero where your own organization on the platform creates the profiles, which is the case for Claude Platform on AWS and Claude Models on Google Cloud (Anthropic managed). Expect one per Google Cloud project that sends IDs on Claude Models on Google Cloud (Google managed). For Microsoft Foundry deployments hosted on Anthropic, the thing you link is the organization holding the Foundry resource.